In a terminal study-buddy written in Python, answers about chemistry print in one block after a pause. The developer wants the words to show up as they are produced and has started assembling the stream URL by hand to add a query string.

Hand-built URLs are unnecessary, because the Python SDK exposes Claude Managed Agents live previews (incremental assistant text delivered while the model is generating) as an argument on its beta stream call:

```python
stream = client.beta.sessions.events.stream(
    session_id=session.id,
    event_deltas=["agent.message"],
)
```

`event_deltas` corresponds to the `event_deltas[]` query parameter and applies to this connection only. The stream now announces each assistant message with `event_start` and follows it with `event_delta` fragments. This session-level stream previews just the primary thread, and the buffered `agent.message` that comes last remains the authoritative text to display.